**When Claude withholds the Continue with Claude dialog box**

With sign-up from your connector, part of the beta service for signing in with Claude, people who add a listed connector see a dialog box offering **Continue with Claude**. The first condition is that Anthropic has turned it on for the listing. If activation is under 2 hours old, the remedy for a missing dialog box is to wait and retry. Beyond that, known cases fall into three groups.

*The account.* Someone who already has the connector and has finished signing in to the product doesn't see the dialog box again unless they remove the connector and add it back. People in a Claude Enterprise organization don't see it. A person adding the connector for a whole Team organization gets none, but members see it on their first connection. It is also absent when an admin manages how members sign in to the connector.

*The connector.* A form that the connector displays in Claude before connecting, such as a region picker, a server URL field, or another required field, suppresses the dialog box. So does adding the server as a custom connector. None appears when the button reads **Reconnect** or **Re-authorize**, which can happen after a failed connection.

*The place of connection.* Claude for iOS and Claude for Android show no dialog box. Adding a plugin, meaning a bundle of connectors and tools, that contains the connector along with others shows none either, though it may still appear during plugin setup.

The connector's test page on claude.ai is an exception to the Enterprise rule: it can display the dialog box for Enterprise accounts.